A freelance consultant has three clients who each want a picture of their system. One runs an AI assistant that delegates work, another moves records nightly into a warehouse, and the third sells an editor that others extend with add-ons. He needs to know what each picture should contain.

The code-map template in Anthropic's Playground plugin, a guide to interactive architecture diagrams built as single HTML files, has an example topic for each:

- An agent system map shows prompts, tools, skills and subagents.
- A data pipeline map shows sources, transforms, sinks and scheduling.
- A plugin/extension architecture map shows core, plugins, hooks and events.

He uses the agent system list for the assistant, the data pipeline list for the nightly job, and the plugin/extension list for the editor. For a specific codebase, the template says to pre-populate 15-25 key components with real file paths.